Every request left in an edited conversation, not only the next one, needs two additions if the Claude API is to drop thinking blocks that would fail the Claude Opus 5.6 prefix check (its test that earlier content is unchanged). The first is a beta header:

```text
anthropic-beta: thinking-binding-controls-2026-08-01
```

The second goes in the request body, next to `display` if that is set:

```json
"thinking": {
  "type": "adaptive",
  "block_binding": { "prefix_mismatch_behavior": "drop_block" }
}
```

Output tokens can rise when blocks are dropped, which makes `block_binding` a temporary measure for edits that can't be avoided.